The `write:members` scope lets an Admin API key call the beta Claude Enterprise endpoint `POST /v1/organizations/users/{user_id}/sign_out` for everyone except the organization's primary owner. That covers owners, members with the `membership_admin` role, and members whose custom roles include the permission to manage owners. Owners and the primary owner can do the same with **Sign out everywhere** on the Members page. Only the member's role in this organization counts, so the primary owner of a different organization can be signed out.